`messages.{i}.content.{j}.thinking.cache_control: Extra inputs are not permitted` is what the Claude API returns when a cache breakpoint, set with `cache_control`, is attached to a thinking block. Thinking blocks don't accept that field, and the request fails as a 400 `invalid_request_error`. Move `cache_control` to a block that comes later. Nothing is lost by doing so, because the thinking that precedes the marked block gets cached along with it.